**I was told the only way to keep Claude Desktop from driving Chrome is to shut off the whole extension for everyone. True?**

That's one of two methods. Members who have both Claude Desktop and Claude in Chrome, Anthropic's browser extension, can start a task in the desktop app and let it handle work in the browser. To disable that without using the extension toggle, edit your organization's Enterprise configuration and disable `isLocalDevMcpEnabled`. The method you heard about also works: an Owner goes to **Organization settings > Claude in Chrome** and toggles the extension off entirely. The Help Center article on Enterprise configuration describes the configuration where `isLocalDevMcpEnabled` lives.